A budget officer is asked where the agency's Claude credits and seats are actually held. She looks for them under the individual teams, and she wonders whether she was supposed to have created a container for them herself.

In Claude for Government, credits and seats live in a billing account. Anthropic sets up one or more billing accounts with the agency, so a deployment may have a single account or several. The teams that the officer was looking at are organizations, groups of users who share seats and policies, and each organization is linked to exactly one billing account. To answer the question, she identifies which billing accounts Anthropic set up with the agency and which organizations each one funds. Tenant administrators, who manage the agency's overall deployment, divide an account's seats among those organizations.